**Q: I'm new to the Anthropic Terraform provider. What exactly is the `anthropic_beta_deployment` resource supposed to represent?**

It manages a deployment, which is a configured instance of an agent. A deployment binds an agent to everything needed to run it autonomously: an environment, credentials, initial events and, optionally, a schedule. In the resource, those pieces correspond to the `agent`, `environment_id`, `vault_ids`, `initial_events` and `schedule` arguments. The resource belongs to the Anthropic Terraform provider, which manages an Anthropic organization and its Claude Managed Agents resources as code. The provider is in public beta, and Anthropic warns that there may be breaking changes that require updates to your configuration.